The proxy message `tls handshake failed` on an MCP tunnel in Claude Enterprise is expected as a single line during a reconnect. It signals a problem when it repeats for each request, which means that Anthropic rejects the proxy's certificate. Before changing anything, look at the pattern in the proxy's log: one line at a reconnect is normal, while a line per request calls for checking the tunnel's CA (certificate authority), the route name, and the server certificate.